Lowering the effort setting on a frontier Claude model, in Claude Chat or Cowork, leaves the model's core capabilities in place. Its judgment, reasoning ability and pattern recognition remain. What goes away is time: Claude spends less of it planning, exploring options in depth, re-reading and verifying its work before it answers.